Editing one sentence in a request to Claude throws away the cached content that follows that sentence, even where the later text is untouched. A writing assistant that rewords the first line of its instructions loses the cache for the rest of those instructions and for the conversation after them. This happens because Claude API prompt caching is a prefix match: only an identical opening stretch of the prompt can be reused. Developers plan the prompt-building code around that limit at the outset.